**`CLAUDE_BASH_NO_LOGIN` in Claude Code**

`CLAUDE_BASH_NO_LOGIN` is an environment variable added in Claude Code 1.0.124, released on September 25, 2025. Setting it to `1` or `true` skips the login shell for the BashTool, the tool through which Claude Code runs bash commands. Either accepted value has the same effect, for example:

```
CLAUDE_BASH_NO_LOGIN=1
```